Before booking time with her cloud administrators, the tech lead of a chess-coaching app wants to know whether her organization can send Claude safety data to its own Google bucket at all. Two pages in the Claude Console answer that on Claude Platform.

The feature is customer-owned storage in Enterprise Frontier Safeguards (beta), which keeps a workspace's Sealed Safety Data in the organization's own bucket. On the Programs page, an organization with access sees Enterprise Frontier Safeguards with a **Configure** button. On the Data retention page, with **Organization** selected at the top, she finds **Connect storage** and checks that **Google Cloud Storage** can be selected.

If that option can't be selected, she contacts her Anthropic account team before starting part 1 of the setup, the check of Google Cloud organization policies.